A long series of tool calls with nothing to reason about between them need not return to the model after each one. On the Claude API, the model can produce a single script that issues all the calls, with sampling resuming only once the script is done. A fixed overhead leaves little benefit for a handful of small calls, or when the model must read each result before the next call. The feature is programmatic tool calling.